**Q: Am I right that playing my own audio into a Zoom Video SDK session on Windows uses a separate virtual microphone interface, not the one for custom video?**

A: You are. The official sample VSDK_sendRawAudio sends custom audio as a virtual microphone by implementing `IZoomVideoSDKVirtualAudioMic`, whereas custom video goes through `IZoomVideoSDKVideoSource` in VSDK_sendRawVideo. The samples guide in the Zoom plugin for Claude says that VSDK_sendRawAudio demonstrates two more things besides the interface: sending PCM audio and matching the sample rate. Its input is PCM samples and its output is the virtual mic. The guide places it fifth and last in its recommended learning path for the Windows samples.